`escape_possible` is a required boolean in the NCR (nonconformance report) contract of the claude-for-manufacturing plugin. It is true when `escape_occurred` is false only because a customer location is `checked: false` and the evidence makes shipment plausible. The contract lists that evidence as orders for the suspect parts promised before today, a shipped or partly fulfilled status, or a customer named on the NCR. A true value makes `verify_shipment_action` required, the named check that settles whether parts shipped.